**Q: To keep deployment simple, I'd like one long-lived box holding the browser, my agent loop and my API key. OK with the Anthropic TypeScript SDK browser toolset?**

No, split them. A browser driven through `browser_toolset_20260801` should run in one container or VM per session, because the pages it visits can steer the model's actions. Give that container or VM:

- a fresh profile
- no credentials
- no mounts beyond the upload roots (the directories that uploads may come from) and the download directory
- no filesystem shared with other tools the model can call

The model loop, the toolset object and the API key all stay outside it. Reusing one browser environment across sessions, or placing the key beside the browser, breaks this isolation.